Suppose a customer approved an app for Linked billing, a Claude API beta, with a monthly spend cap of $200 USD and now wants a different amount or wants to disconnect. The app's support team should send them outside the product, because approval, caps and unlinking all happen on pages that Anthropic runs, and Anthropic sends related emails too. For changes after approval, the destination is the customer's Linked platforms page: platform.claude.com/keys/linked-platforms.